**I already have Snowflake hooked up in my personal claude.ai connectors. Doesn't Claude Tag just reuse my login when someone in a channel asks about the warehouse?**

No. The Snowflake connector for Claude Tag is a separate thing from the connectors that members add to their own claude.ai accounts. Claude Tag reaches the warehouse with a credential that belongs to Claude, not to you or to any other person, and it talks to Snowflake through Snowflake's HTTP API.

In practice, an admin adds Snowflake under Organization settings > Claude Tag > Claude's connectors, using a token generated for a dedicated Snowflake user. What Claude can query in a channel is set by that user's role, not by the permissions on your own Snowflake login.